# Decision guide: Microsoft connectors and sign-in for Claude for M365 on a third-party platform

An organization that runs Claude's Office add-ins through Amazon Bedrock, Google Cloud Vertex AI, Microsoft Foundry or an LLM gateway can list its connectors (MCP servers) in `mcp_servers`. Three Microsoft-related choices come up when filling in that list.

**Should Anthropic's hosted Microsoft 365 connector be on the list?**
No. The connector at `microsoft365.mcp.claude.com` is unsupported in the add-ins on a third-party platform. An entry for it gives users nothing they can connect to, and there is no configuration on your side that makes it work, so leave it out.

**Does it have to stay for the sake of Claude Desktop users?**
It doesn't. Claude Desktop takes its list from a different key, `managedMcpServers`, so deleting the entry from the add-ins' `mcp_servers` changes nothing there. The separation also holds for the Enterprise Admin Console: Microsoft 365 entries that the console sets up for Claude Desktop are skipped by the add-ins and don't show up in their "Connectors" menu.

**Can your own MCP server sign users in with Microsoft Entra ID?**
Yes, through an intermediary. The add-in's OAuth sign-in needs an authorization server with a `registration_endpoint` that accepts dynamic client registration, and Entra ID offers no such registration. Naming Entra ID directly as the MCP server's authorization server therefore doesn't work. Operate your own authorization server that satisfies the add-in's OAuth sign-in requirements, and have it redirect users to Entra ID. That server then sends the browser to `https://pivot.claude.ai/auth/gateway-callback` and issues the tokens.